**The OAuth client ID in Claude's custom connector dialog**

The dialog for adding a custom connector in Claude accepts an OAuth client ID. A customer who has registered a client with the developer of a remote MCP server can enter its ID there, and Claude then identifies itself to the server's authorization server with that ID. This customer-supplied client ID is an alternative to the other two options, which are the Client ID Metadata Document (CIMD) that Anthropic hosts and Dynamic Client Registration (DCR).